**I've verified the `_meta`, the connector type and my account, yet none of my MCP Apps is on Claude's Artifacts page. What's left?**

Organization access. A user's organization must have access to entry points, the tool marks that let Claude list MCP Apps on the **Artifacts** page.

To check your own organization, refresh the connector's tools list (select it at claude.ai/customize/connectors/yours, open the three-dot menu, click **Refresh tools list**), then reload Claude on the web. If none of your apps is listed and they meet all the other conditions, your organization may not have access. Claude shows no error either way, so this is an inference by elimination. Keep the app working without an entry point.